Before designing anything larger, the maker of a pub-quiz web game wants to send one question to Claude from TypeScript and see an answer come back. He has installed `@anthropic-ai/sdk` and needs the shape of a simple call.

A basic message request in the Claude API TypeScript SDK goes through `client.messages.create`, which is awaited:

```typescript
import Anthropic from "@anthropic-ai/sdk";

const client = new Anthropic();

const response = await client.messages.create({
  model: "claude-opus-5-6",
  max_tokens: 16000,
  messages: [{ role: "user", content: "What is the capital of France?" }],
});
```

Three parameters appear in this request. `model` selects the model, here `claude-opus-5-6`. `max_tokens` is set to 16000. `messages` is an array of turns, each with a `role` and `content`, and the quiz question is a single turn with the role `user`. The answer arrives in `response.content` as an array of content blocks.